Getting the saved conversation back after reopening a stopped session became more dependable in Claude Code v2.1.214. The change concerned background sessions, the conversations that agent view (research preview) lists and that run with no terminal attached. With that release, the conversation was restored on reopening even if Claude Code couldn't read one of the folders in the transcript store.